The head of application security at a regulated company has the same number of reviewers as before, while developers using coding agents send far more changes for approval. She wonders whether her only choices are to delay everyone or to skim. Anthropic's AI-native SDLC playbook, a guide to the software development lifecycle (SDLC), uses security as its example of a bottleneck. Security teams are sized for human output, it says, so when agents multiply code output, either the review queue builds or code ships under-reviewed. The playbook holds that a regulated organization can't accept either outcome. Its conclusion is that the organization's security and policy checks have to keep pace with the agents, and that securing agentic AI and realizing its productivity gains requires transforming the traditional lifecycle as much as implementation has been transformed.